**Q: If someone quits Claude Desktop halfway through a Code session, the work just sits there until they reopen that session, doesn't it?**

That belief is out of date for third-party deployments. Claude Desktop v19.39161.1 (December 17, 2026) changed Code sessions that a quit or an update interrupted: they continue at the next launch of the app, without anyone opening them. Tasks behave the same way.

The consequence for administrators is that work can run on your organization's model provider while nobody is at the computer. To prevent it, tell people to press Stop on the session before they quit Claude Desktop.